**Project rules that vanish in a trimmed checkout**

Elena trimmed Claude Code's isolated working copies down to the two folders her payments team edits. Creation became quick, but when she looked inside one of the copies, the team's shared settings file and rules folder were absent.

She had configured `worktree.sparsePaths`, the Claude Code setting that checks out listed directories through git sparse-checkout in new git worktrees. Claude Code writes those directories plus root-level files. The repository's `.claude/settings.json` and `.claude/rules/` sit in the `.claude` directory, which she had not listed.

Adding `.claude` to the array fixes it:

```json
{
  "worktree": {
    "sparsePaths": [".claude", "packages/my-app", "shared/utils"]
  }
}
```

Each worktree now contains `.claude`, `packages/my-app`, `shared/utils`, and the root-level files. Anyone setting `sparsePaths` should include `.claude` so that every worktree carries the repository's settings and rules.